"Which package do I install for the pixel math?" asks a game programmer who wants a moving background in the Claude Code Desktop app's Code tab. She needs the `claude-code/shader` module, which Claude Code itself provides to a mod's shader file. A mod is a Claude Code plugin, and its shader file is TypeScript that computes pixel colors on the GPU. The module offers functions such as `length`, `max`, `min`, `mix`, `picture`, `pointers`, `shader`, `smoothstep`, `values`, `vec2`, `vec3` and `vec4`. A pass is defined with `picture`, whose function runs once per pixel and returns that pixel's color. The default export lists the passes, which run in order.

```typescript
import { picture, shader, vec3, vec4 } from 'claude-code/shader'

const glow = picture(pixel => {
  const color = vec3(0.25, 0.55, 1)
  const alpha = 0.7
  return vec4(color * alpha, alpha)
})

export default shader({ passes: [glow] })
```

The `Shader` element that runs it requires Claude Code v2.1.326 or later.